One Claude Tag Bundle attached to four Slack channels produces four records, one per channel, and attaching it to a Slack workspace adds one more. No channel or workspace can have that same Bundle attached twice. These records are called Bundle targets. In the beta Claude Tag API (Claude Enterprise organizations only), they are `beta_claude_tag_bundle_target` objects on `beta/organization/claude_tag/bundles/targets`.